**Q: Block Claude from driving the iOS Simulator in Claude Desktop but keep it for humans. Possible?**

Yes. The managed setting `disableMobileSimulatorTools` blocks Claude's tools for controlling and capturing devices in the iOS Simulator pane of Claude Desktop's Code tab, and the pane stays usable for the user's own taps.

```json
{
  "disableMobileSimulatorTools": true
}
```

Write the value as the JSON boolean `true`; the string `"true"` is ignored. You can set the key in your organization's managed settings file or push it through the admin console. It differs from the **Mobile simulators** toggle that may appear in the admin settings console, which turns off the iOS Simulator pane as well as Claude's simulator tools for the organization.